# Decision Guide: Is Claude Pro the Right Plan?

Four questions separate the Claude Pro plan from the other ways of paying for Claude.

**1. Is the plan for one person or for a team?**
Pro is a paid plan for the Claude chat experience, built for individual consumers and sold in certain supported locations only. If an organization wants its team working with Claude, the Team and Enterprise plans are the ones to evaluate.

**2. Is the organization a nonprofit?**
Eligible nonprofit organizations can receive discounted pricing through Claude for Nonprofits. That discount covers the Team and Enterprise plans.

**3. Is the Claude API needed?**
A Pro subscription does not cover API usage through the Claude Console. A developer who wants Pro's enhanced chat features and also wants to call the Claude API needs to set up Console access and pay for that API usage separately.

**4. Will Pro's included usage be enough?**
An individual who needs more has two routes. The Max and Ultra plans give individuals more usage than Pro. Alternatively, a Pro subscriber can enable usage credits, a feature that lets work with Claude continue past the plan's included usage limits.

| Situation | Where to look |
|---|---|
| Individual using Claude chat | Pro |
| Individual who needs more usage than Pro includes | Max, Ultra, or usage credits on Pro |
| Organization with a team | Team or Enterprise |
| Eligible nonprofit | Discounted Team or Enterprise pricing |
| Claude API usage | Claude Console, paid separately |